# Briefing for Product Counsel: What the Daily Launch Radar Provides

**Subject.** Launch-watcher is an agent defined in `product-legal/agents/launch-watcher.md`, part of the Product Counsel Plugin in Anthropic's claude-for-legal GitHub repository. It watches a Jira or Linear launch tracker for launches that likely need legal review. The situation it is designed to prevent is one in which counsel first learns of an unreviewed launch two days before it ships.

**Cadence.** The intended rhythm is daily, and each run covers tickets with launch dates in the next 30 days. Someone has to arrange the run, because, as the agent file notes, Claude Code agents do not self-schedule. A calendar block, a cron job or a team ritual can serve as the morning reminder to invoke it.

**What arrives.** The output is a digest titled "Launch radar", arranged in three groups:

- "Likely needs review" lists individual tickets with their ship dates and a reason: a matched pattern from the company's risk calibration table, an AI component flag, or a privacy keyword with the note "PIA likely required" (a privacy impact assessment).
- "Already reviewed (FYI)" gives a count of tickets in the window that have legal sign-off.
- "On the calendar but looks fine" gives a count of UI, infra or copy changes with no legal trigger.

When no ticket needs review, the digest is a short all-clear.

**What stays with counsel.** The agent file confines launch-watcher to flagging. A human performs the full launch review. Ticket statuses are left untouched, so the agent cannot serve as a block on a launch. Product managers are not pinged by the agent; the digest goes to the legal channel, and counsel reaches out if needed. The plugin's README describes every output as a draft for attorney review and not a legal conclusion.